Although nothing is generated during a zero-token warm-up of the Claude API prompt cache, the call should not be stripped down to a bare system prompt. Thinking and effort settings become part of the rendered prompt, so the entry written by the `max_tokens: 0` request may be one that real traffic never hits unless those settings agree. For an app whose live requests use adaptive thinking, agreement means copying two values into the warm-up: the effort level, such as `output_config={"effort": "high"}` in Python, and the `thinking` value, such as `{"type": "adaptive"}`.